Building a data table and later changing it are part of private-market deal research in Claude, and a group of five connector tools covers that work. Their names are `grasp_create_table`, `grasp_import_table`, `grasp_compose_table`, `grasp_update_table` and `grasp_add_research_column`. As the shared `grasp_` prefix indicates, all five belong to Grasp, the connector listed in the Claude marketplace for finding, screening and analysing private-market opportunities.